**Which key sets the background, main text, and faint text**

To choose the background of the Claude Desktop Code tab from a Claude Code mod (v2.1.324 or newer in that tab), set `surface-0`. Main text comes from `text-primary`, and faint text from `text-muted`. All three take six-digit hex values and sit inside `anchors`, under `gray`. This JavaScript object gives light mode a cream background:

```javascript
light: {
  gray: { anchors: { 'surface-0': '#efe6d3', 'text-primary': '#2a241d', 'text-muted': '#6a5f50' } },
},
```

Write a `dark` object of the same shape for dark mode, add a `label` such as `'Paper'`, and pass all three to `makeColors`.